**Does the Zoom plugin for Claude say anything about how Contact Center web integrations start up and run?**

Yes. The Zoom plugin is a partner-built Claude plugin in the anthropics/knowledge-work-plugins GitHub repository, made for planning, building and debugging Zoom integrations. Among its Contact Center web references is a document titled "Web Lifecycle and Event Model". It describes four runtimes, each with its own ordered list of steps:

- the Contact Center App Runtime (Zoom Client)
- the Web Campaign SDK Runtime
- the Video Client Runtime
- the Smart Embed Runtime

After the four lifecycles, the document closes with a short state strategy for session data and event handlers. The file is at `partner-built/zoom-plugin/skills/contact-center/web/concepts/lifecycle-and-events.md`.